The BS Balance Check, Cash Tie-Out and Cash Monthly vs Annual are three of the check formulas in the 3-statement-model skill's formula reference in anthropics/financial-services. The first tests that the balance sheet (BS) balances, the second compares balance sheet cash with ending cash on the cash flow statement (CF), and the third compares monthly and annual closing cash. Each must equal 0.

```
BS Balance Check:       = Assets - Liabilities - Equity  (must = 0)
Cash Tie-Out:           = BS Cash - CF Ending Cash       (must = 0)
Cash Monthly vs Annual: = Closing Cash (Monthly) - Closing Cash (Annual)  (must = 0)
```